Someone browsing the Claude marketplace who wants to know whether Anthropic has checked who built a plugin can look at its developer tier. The Verified tier marks plugins whose developers have had their identity verified by Anthropic. DevExpress holds that tier for its WinForms plugin, which appears under the Engineering and Code categories with the name Dx Winforms.